Writing, scheduling, checking and comparing campaigns, improving subject lines, managing templates and reaching the rest of GoHighLevel are divided among seven skills. In that order, the skills are `write-email-campaign`, `schedule-email-campaign`, `check-email-results`, `compare-email-campaigns`, `improve-email-subject`, `manage-email-templates` and `more-gohighlevel-tools`. All seven are included in the Claude marketplace plugin Email Marketing for GoHighLevel, a MakeBox plugin.